`extract_figures(pdf_path, output_dir)` is a sketch in the pdf skill's REFERENCE.md (Anthropic's anthropics/skills repository) that pairs pypdfium2, a Python binding for PDFium, with image processing. Each page is rendered with `page.render(scale=3.0)`, turned into a PIL image by `bitmap.to_pil()`, converted by `np.array(img)`, and masked for non-white regions. The reference's own comments call this simplified and say a real implementation would need more sophisticated detection. Finding contours, extracting bounding boxes and saving the figures are not implemented.

```python
import pypdfium2 as pdfium
from PIL import Image
import numpy as np

def extract_figures(pdf_path, output_dir):
    pdf = pdfium.PdfDocument(pdf_path)
    for page_num, page in enumerate(pdf):
        bitmap = page.render(scale=3.0)
        img = bitmap.to_pil()
        img_array = np.array(img)
        mask = np.any(img_array != [255, 255, 255], axis=2)
```